**`items.traces.max_content_bytes`**

`max_content_bytes` is a read-only Number in the `traces` block of each item from `anthropic_telemetry_destinations`, a data source of the Anthropic Terraform provider. It is the most bytes of content that one exported span can contain. A `null` value means that only the API's maximum applies. When content is longer than the limit, the API shortens it to this size before it delivers the span.

```
items.traces.max_content_bytes   # Number, or null
```